Nothing gets created or switched off until one decision is made: will the Claude API integration use a personal key or a service account key? With the type settled, the new key is created and then deployed to the integration. Only afterward is the old key retired. This sequence of deciding, creating, deploying and retiring is the Claude Platform procedure for replacing a legacy workspace key with a key tied to an identity.